A malicious command that no sandbox restriction can be counted on to stop, and that can start with no permission prompt when auto-allow mode is in use, is the risk of letting sandboxed commands create user namespaces in Claude Code. Protected paths and the credential files listed in `credentials.files` are among the restrictions that stop being dependable. The key that brings this risk is `sandbox.allowNestedUserNamespaces` (Linux and WSL2, v2.1.305 or later, default `false`), and anyone whose organization has a security team should consult that team before enabling it.